A federation rule that spans more than one workspace obliges a Kubernetes pod to state its workspace, a `wrkspc_...` ID, in `ANTHROPIC_WORKSPACE_ID`. The pod's environment for Workload Identity Federation (WIF) with the Claude API holds four other values. The organization's UUID belongs in `ANTHROPIC_ORGANIZATION_ID`, the `svac_...` ID of the Anthropic service account in `ANTHROPIC_SERVICE_ACCOUNT_ID`, the rule's own `fdrl_...` ID in `ANTHROPIC_FEDERATION_RULE_ID`, and the path of the projected token in `ANTHROPIC_IDENTITY_TOKEN_FILE`.